Tomás runs sprint reviews for a mobile team that tracks its work in Linear. He has usage numbers for the team's AI coding assistant, but he wants them beside the actual tickets so the review shows what got done.

Anthropic's `claude-code-monitoring-guide` repository has a sample Claude Code Productivity Report that does this under the heading "Linear Integration Metrics". Drawing on the Linear MCP integration, it lists issues completed (9), issues created (15), development issues in progress (6, KAS-10 through KAS-15), the completion ratio (60%) and the average issue age (1 day). It then names the active development tickets grouped by priority: urgent and high items such as "KAS-10: Fix authentication timeout bug (Urgent)" come first, and KAS-13 sits under lower priority. The tickets and counts are sample data, so Tomás should copy the layout and not the values.